A manufacturer keeps separate production and staging accounts with the same quality-tracking vendor. Its defect-sorting agent on Claude Managed Agents calls the vendor's MCP server as itself, and the developer must indicate which of the two accounts is meant.

Workload authorization grants (WAG), in beta on the Claude API by request, cover this with `aud_tenant`, an optional field on the `wag` credential. Its value is the identifier of the manufacturer's account on the authorization server:

```json
{"type": "wag", "mcp_server_url": "https://mcp.example.com/mcp", "aud_tenant": "acme-prod"}
```

He sets it if the server requires one, which is typical when a customer has several accounts on a single server. The vendor's documentation states which optional fields to fill in. The name differs by SDK: `audTenant` in Java and PHP, `AudTenant` in C# and Go. Because the field is immutable, changing it means replacing the credential.